# Test plan: one case for each bug a Claude model switch can trigger

**Scope.** A harness on the Claude API whose primary model is Claude Fable 5.1, which replays `thinking` blocks and falls back to other Claude models. The prefix check verifies that content before a replayed block is unchanged. Changing `model` never fails it alone, but a switch can set off three kinds of harness bug.

**Case 1: stripping or rebuilding.** Force a fallback and compare the outgoing `messages` with the stored history. Pass: every thinking block is present.

**Case 2: re-rendered text that persists.** Force a downgrade, recover, and inspect the first Fable 5.1 request afterward. A leftover banner in `system`, or a prompt keyed to whichever model answered last, arrives with blocks minted under the old text. The result is `system_rerendered`, `tool_set_changed` or `tool_schema_changed`. Do not stop at the fallback turn, where the older model reports only the model drop.

For this case, run `prefix_diff.py`, the script that compares request pairs. It passes a round trip through a model that doesn't run the check, which it recognizes by Claude API ID, provided the return request undoes the change to `system` or `tools`.

**Case 3: a shape the target rejects.** Send the fallback request to each model in the route.

- A 400 whose text names the `thinking` field is request validation refusing that configuration, not a binding failure. The repair keeps `messages` and picks a `thinking` setting and message shapes that each model accepts.
- Include a history with a mid-conversation `role: "system"` message. Claude Sonnet 5, which the Mid-conversation system messages page does not list, accepts neither these nor `tool_addition`, `tool_removal` or `clear_at`. Pass: its requests omit them while the stored history keeps them.